**Our team uses Claude Platform on AWS. Is the curl call for getting a dream the same bearer-key request to api.anthropic.com?**

The request differs. On Claude Platform on AWS you fetch a dream (an asynchronous memory-store reorganization job) from a regional `aws-external-anthropic` host and sign the call with SigV4, using your AWS access key, secret key and session token. You also send your workspace ID in `anthropic-workspace-id`.

```bash
curl https://aws-external-anthropic.$AWS_REGION.api.aws/v1/dreams/$DREAM_ID \
    -H 'anthropic-version: 2026-10-21' \
    -H 'anthropic-beta: dreaming-2026-04-21' \
    --aws-sigv4 "aws:amz:$AWS_REGION:aws-external-anthropic" \
    --user "$AWS_ACCESS_KEY_ID:$AWS_SECRET_ACCESS_KEY" \
    -H "x-amz-security-token: $AWS_SESSION_TOKEN" \
    -H "anthropic-workspace-id: $ANTHROPIC_AWS_WORKSPACE_ID"
```

The version and beta headers match those used against Anthropic's own endpoint. The Dreams API is in research preview, so its shapes may change without a deprecation period.